A research-notes service shows customers how much text Claude processed for each question. One customer with a huge notebook sees "50 tokens" and reports the meter as broken. The code displays only `input_tokens`.

When a Claude API request uses prompt caching, input is split across three `usage` fields, and the total is their sum:

```text
total_input_tokens = cache_read_input_tokens + cache_creation_input_tokens + input_tokens
```

The first term counts tokens retrieved from the cache, the second counts tokens newly written to it, and the third counts tokens after the last cache breakpoint, where the cached part of the prompt ends.

Suppose the notebook is 100,000 tokens, all read from cache, nothing new is cached, and the question after the breakpoint is 50 tokens. The response reports `cache_read_input_tokens` of 100,000, `cache_creation_input_tokens` of 0 and `input_tokens` of 50. The meter should show 100,050 tokens processed.